An IT director gave every employee a login to an AI assistant two months ago. Productivity looks the same as before, and he is unsure whether the rollout failed or whether he should have started with a small group.

Canto's experience, as CEO Wain Kellum tells it in Anthropic's customer story, speaks to both doubts. Canto, a digital asset management software company, made Claude available to the entire company. Kellum said Canto found that until a person has enough experience with the tool to understand what's possible, access alone has little impact on productivity.

Canto could have slow-rolled the process and chose not to. Kellum's reason was that the company wanted to get down the learning curve as quickly as possible, so that it could collectively start building a different, faster, and more efficient operating model.